**What does the date in an MCP version string mean?**

*I keep seeing the Model Context Protocol version written as something like `2026-07-28`. Is that the release date of the latest update?*

Not exactly. The Model Context Protocol (MCP) identifies its versions with strings in the format `YYYY-MM-DD`, and the date marks the last day on which backwards incompatible changes were made to the protocol. So `2026-07-28` tells you when the most recent breaking change for that version was made. It doesn't tell you when the specification was last edited, because compatible updates leave the identifier as it is. Treat the version as a string in year, month, day order.